**What happens if our production gate hook fails to run? Does Claude Code ship the release anyway?**

No, provided the job is configured to fail closed. Run the production job with `--permission-mode dontAsk`, which denies any call that would otherwise prompt, and leave the MCP `release` tool off the production allowlist. That mode still runs a call a PreToolUse hook approves, so the hook's allow becomes the only way through. When the hook fails to run, nothing approves the call and the release is denied.

Treat `rollback` differently. It stays on the production allowlist, next to `status`, because it is a runbook that was approved in advance.